Two independent timings of one operation, one from Fusion toolpaths and one calculated feature by feature, can serve as each other's bounds. If only one of them ran, a spread recorded in the cutting data table is the next choice, and with neither available the estimate stays a single point. For hours built from first principles, the named assumptions themselves generate the range. The Claude for Manufacturing plugin's quote-build skill applies the first sequence at rung 3 (geometry-derived, via the CAM path and the feature path) and the assumption rule at rung 4 of its hours ladder.